**Q: Our pilot migration went well, and now my director wants to know how this scales to the big systems. What does the later stage look like in practice?**

From month 3 onward in the example timeline in Anthropic's Code Modernization Playbook, teams expand on proven patterns and tackle increasingly complex systems, such as core actuarial engines, real-time risk modeling platforms and integrated policy calculation systems. AI agents now work with accumulated knowledge: they reuse proven conversion patterns, identify common anti-patterns before those cause issues and suggest architectural improvements beyond translation. Teams establish a "modernization factory" approach, which consists of parallel teams working on different systems, shared libraries of conversion utilities, automated testing frameworks and continuous knowledge capture.